**After clicking "Export data" in Claude**

If nothing appears immediately after a Claude user requests an export, a small delay while the export is generated may be the reason. The place to look is the inbox of the email address tied to the Claude account, since that is where the result is sent once processing finishes. What arrives is a download link, and retrieving the data through it requires being signed in to the same account.